Imagine writing a persona for a Claude-based application and stopping at a name and a job title. More can be done to help the model emulate the character's traits and generalize them. The developer can describe what the personality is like, what background the character has, and which specific traits or quirks mark the character out. Providing that level of detail during character setup is the tip Claude Platform attaches to setting a role through the system prompt.